`POST /v1/vaults/{vault_id}/credentials/{credential_id}/mcp_oauth_validate` is the Claude Managed Agents (beta) endpoint for working out why an `mcp_oauth` credential, the OAuth type a vault stores for an MCP server, failed to refresh. The correct handling depends on the type of error, so the result guides your decision. The Python SDK wraps the endpoint as follows:

```python
validation = client.beta.vaults.credentials.mcp_oauth_validate(
    credential.id,
    vault_id=vault.id,
)
print(validation.status)  # "valid", "invalid", or "unknown"
```

In TypeScript the method is `client.beta.vaults.credentials.mcpOAuthValidate(...)`.